**Q: Can we restrict where staff get Claude Code plugins from? An example I saw listed an npm entry.**

Yes. The managed setting `strictKnownMarketplaces` limits which marketplaces people can add and install plugins from. Administrators set it in Claude Code's managed settings as a list of entries:

```json
"strictKnownMarketplaces": [
  {
    "source": "github",
    "repo": "acme-corp/approved-plugins"
  },
  {
    "source": "url",
    "url": "https://plugins.example.com/marketplace.json"
  }
]
```

The first entry names a GitHub repository, and the second gives the URL of a marketplace file. As for npm, one screenshot in Anthropic's Claude Academy course on Agent Skills shows this list with an `npm` entry, and that entry matches nothing. The example above uses a `url` entry in its place, so copy this form.